Streaming a meeting to YouTube, Facebook or custom RTMP with the Zoom Meeting SDK relies on `GetMeetingLiveStreamController()`, the getter for `IMeetingLiveStreamController`. Telephone dial-in and dial-out over PSTN rely on `GetMeetingPhoneHelper()` and `IMeetingPhoneHelper`. Integrating room systems that use H.323 or SIP relies on `GetH323Helper()`, whose name omits the word "Meeting" found in its interface, `IMeetingH323Helper`. According to the singleton hierarchy guide in the Zoom plugin (anthropics/knowledge-work-plugins), these features are limited to Windows.